Sharing one coherent Claude Code setup with teammates, or reusing it across projects, means passing along several customizations together. These can include skills (procedures loaded when invoked), subagents (isolated assistants for side tasks), hooks (handlers that fire on lifecycle events), and output styles (instructions injected into the system prompt). Per Anthropic's article on steering Claude Code, published June 18, 2026, a user who has a few of them working can bundle them as a plugin.